**`trustBootstrapLocalExec` replaced by `trustBootstrapDelivery` (Claude Desktop)**

`trustBootstrapLocalExec` became an unrecognized key in Claude Desktop v2.37337.1 (2026-10-13): the setting stopped applying and its deprecation notice stopped appearing. Its replacement is `trustBootstrapDelivery`. Until that key was set, a `bootstrapUrl` set by device management was trusted without asking each user (on Windows, machine policy only), and any other `bootstrapUrl` asked each user.